A team building a Claude support chatbot may want a more advanced model yet worry that its higher base latency will leave customers waiting. Longer processing matters less when the customer watches the answer appear piece by piece. That progressive display comes from streaming the response, which in some cases, though not all, opens the way to the higher-latency model.